**Sixteen random bytes, kept on the server**

Sixteen cryptographically secure random bytes, converted to a hex string, make up the OAuth `state` value that guards against Cross-Site Request Forgery (CSRF). The value is saved on the server, in the user's session, so that the callback can be checked against it later.

```javascript
const crypto = require('crypto');
const state = crypto.randomBytes(16).toString('hex');
req.session.oauthState = state;
```

The last two lines run in the `/auth` route handler, after the `crypto` module has been required. They come from the Node.js example on the OAuth state-parameter page of the Zoom plugin for Claude, in anthropics/knowledge-work-plugins.